The Testing group in the checklist for effective Agent Skills has four items to verify before a Skill is shared:

* At least three evaluations have been created.
* The Skill has been tested with Haiku, Sonnet and Opus.
* It has been tested with real usage scenarios.
* Team feedback has been incorporated, if applicable.

Because the second item names three Claude models, a Skill tried on only one of them hasn't passed. The fourth item is the only conditional one.